The "Jurisdiction note" is a one-line callout that the `claim-chart` skill of Anthropic's claude-for-legal litigation-legal plugin puts at the top of a civil element chart. It appears when a Delaware, New York or California formulation differs materially from the baseline elements. Its template reads: "You told me this is a [DE/NY/CA] matter. Here's how [jurisdiction]'s formulation differs from the baseline: [divergence]. The chart below uses the [jurisdiction] formulation. If that's wrong, say so and I'll reload."